**Q: Zoom OAuth keeps giving me four-digit errors starting with 47. What do they mean?**

The OAuth runbook in the partner-built Zoom plugin for Claude (anthropics/knowledge-work-plugins on GitHub) has a fast decision tree that decodes these Zoom OAuth errors:

- **4709** is a redirect mismatch. Fix the exact redirect URI.
- **4702/4704** is invalid client. The client credentials or the app are wrong.
- **4733/4734** are code errors. The auth code is expired or invalid, so restart the consent flow.

The tree has one more branch with no number attached. When scopes are missing, add the scopes and re-authorize. For 4709, the runbook's definition of an exact match covers scheme, host, path and trailing slash.